**I saw "Verified" on the Hermoso Ads Reporting listing. That means Anthropic checked who the developer is, correct?**

Correct. Verified is the developer tier shown for Hermoso Ads Reporting in the Claude marketplace, and the listing defines it this way: "Verified plugins come from developers whose identity Anthropic has verified." In this case the developer is Hermoso AI. The label is described as a statement about the developer's identity. If you are browsing for the plugin by topic, it appears under three categories: Marketing, APIs and Websites.